# Decision guide: which Claude Code version error is this, and can I keep working?

Claude Code can show several 400 errors related to its version. Read the message, then follow the matching branch.

**Does it say `does not support this model`?**

```text
API Error: 400 Claude Code 2.1.219 does not support this model; version 2.1.255 or newer is required.
```

This is the per-model form of the error code `claude_code_version_too_old`: the selected model needs a newer Claude Code. You can stay in the current session by switching to another model. In the CLI, run `/model`. With the TypeScript Agent SDK, call `setModel()` on the `Query` object in streaming input mode. With the Python Agent SDK, call `set_model()` on `ClaudeSDKClient`. To use the original model, update Claude Code and start a new session.

**Does it say `required for your organization`?**

```text
API Error: 400 Claude Code 2.1.285 or later is required for your organization. You're on 2.1.240.
```

The error code is the same, but the minimum is organization-wide, so update before you continue. Treat the earlier wording, `Claude Code ... is older than the minimum version required by your organization's policy`, the same way.

**Does it mention auto mode?**

```text
API Error: 400 Auto mode needs a newer version of Claude Code
```

Auto mode is the Claude Code mode that evaluates the safety of actions, and this refusal has two possible causes. Your version may be below the minimum the API accepts for an auto mode request, or the request may be missing auto mode's server-side check. Update Claude Code, then restart it or rerun your `claude -p` command. If you are already on v2.1.345 or later, look at your gateway, the service your requests pass through on the way to the API, since it may be removing the check.